The organization's security scan acts as a gate on sharing a Claude plugin with specific people on Team and Enterprise plans. A plugin that hasn't passed it can't be shared, and that covers three situations: the scan is still running, the scan has blocked the plugin, or the scan can't finish. In each of them, **Share** either doesn't appear on your plugin or only copies a link.